A developer of a podcast research assistant has been drafting a paragraph for the agent's system prompt that explains where past episode notes live, and worries about keeping it accurate for every show. That paragraph is unnecessary on Claude Managed Agents. The notes sit in a memory store (public beta), a persistent collection of text documents mounted in the session container at `/mnt/memory/<store-name>/`.

For each attached store, a short description is injected into the system prompt automatically. It covers the mount's name, its path, the `instructions` value and the access mode. The agent learns that the store exists without the developer mentioning it. Any extra direction, such as "Check past episodes before suggesting guests," can go in the optional `instructions` field of the `memory_store` entry in the session's `resources[]` array.